# Edit, disable or delete: choosing an action for a Claude telemetry destination

An admin of a Claude Console organization manages each OpenTelemetry destination, the record of an OTLP endpoint and its credentials to which the Claude API sends spans, from the destination's own page. Open it by clicking the destination on the OpenTelemetry settings page with the **Workspace** filter on **All**.

**The observability vendor issued a new key.** Edit the header and click **Save**. A value can hold up to 4,096 bytes.

**A gateway needs extra headers.** Add them and save, within the limits: 20 headers for the destination, 128 bytes for a name, and 16,384 bytes for all names and values combined.

**The collector moved to another hostname.** Edit the **OTLP endpoint URL**, and have the credentials ready, because a host change means typing the header values in again. Check the **Traces endpoint URL** as well. If it is set, either give it the same new host or clear it.

**Export should pause.** Click **Disable**, and later **Enable**. Deliveries end within about a minute. The API drops the spans for a disabled destination and doesn't send them after it is enabled again.

**The destination is no longer wanted.** Choose **Delete** in the **More actions** menu. Here too, deliveries stop within about a minute, so a few spans can still arrive right after the click.

Other admins can follow these changes by email. The organization's admins can be notified when someone adds a destination or alters where or what it sends. They can also be notified when deliveries keep failing or the API disables a destination.